# Choosing who can use your Sign in with Claude app

A Sign in with Claude app (beta) is an OAuth app in the Claude Console, and its audience determines whether Anthropic has to review it.

| Audience | What to do | Review |
| --- | --- | --- |
| A few people trying the integration | Leave the new app in testing and list them under **Test users** | None |
| Members of your Claude Console organization | Select the organization under **Who can link** | None |
| Any Claude user | Publish with **Submit for review** | Yes, on the standard path |

**Pick testing** while you build. A new app accepts only test users, a group that already includes its creator. You add others by Claude account email address on the **Settings** tab.

**Pick your organization** for an internal tool. On **Settings**, choose the organization under **Who can link** and save. The status turns **Active** without a review, yet people outside the organization still can't sign in.

**Pick publishing** for a public product. Save edits on all tabs first, since unsaved changes block submission. Organizations that Anthropic invoices are a special case: their apps go live on publishing.

Consider future plans before choosing organization-only access. Widening the audience later can lock members out until Anthropic gives approval. The route depends on the app's review history:

* If Anthropic has approved the app, **Any Claude user** is available under **Who can link**, and the homepage has to be on a proven domain, meaning one whose control you have demonstrated.
* If Anthropic hasn't approved it, the option is **Test users only**. Put up to 10 members under **Test users** before saving, and then publish.